**Section structure of math plans in `k12-lesson-plan-creation`**

`k12-lesson-plan-creation` is a skill in Anthropic's k12-teacher-skills repository that builds standards-aligned lesson plans. Its math reference file, `references/math.md`, prescribes five sections for every math plan, in this order: At a glance, Learning goal, Vocabulary & anticipated challenges, Lesson sequence, and If you adapt this lesson. The structure applies to both curriculum paths: IM-confirmed, where signals suggest the teacher uses Illustrative Mathematics, and not IM-confirmed, where such signals are absent.